How many documents and columns a review covered, when it ran, and how many cells in each column ended up answered, not_present, unclear or needs_review can all be read in one place in the tabular-review skill's workbook. The same place names the columns flagged by the normalization pass and carries the verification reminder text. The Excel Output Spec in anthropics/claude-for-legal assigns this content to the `_summary` sheet.